**Q: I enabled the Meeting Request Extractor from the Claude Agent SDK email agent demo because its description says it "creates calendar events". Nothing is showing up on my calendar. Did I miss a setting?**

No, the example handler contains no calendar code, despite that description. Once Claude's structured result confirms a meeting request, this TypeScript listener does three things in order:

```typescript
await context.notify(meetingInfo, {
  priority: "high"
});

await context.addLabel(email.messageId, "meetings");
await context.starEmail(email.messageId);
```

First it sends a high-priority notification, where `meetingInfo` is a string holding the title plus any date, time and location that were found. Next it adds the "meetings" label so the email is easy to find, and finally it stars the email. Calendar creation is something you would have to add to the handler yourself.